Suppose messages 1 to 30 of a conversation were sent to the Claude API for summarizing, and messages 31 to 34 were added while it worked. The next request leaves out 1 to 30, no more and no fewer, and begins with the summary, followed by 31 onward. That summary is the `compaction` block returned by on-demand compaction (beta `compact-2026-09-04`), and the request that first uses it this way adopts it. Two positions are valid for the block: a standalone `assistant` message at the head of `messages`, or the opening content block of the first message that was kept.